Mei-Ling, a cloud engineer at a logistics firm, is planning the order of steps for a Google Cloud bucket that will receive inference data from Anthropic. She wonders whether she can register the bucket with Anthropic first and grant permissions afterwards.

The Anthropic Terraform provider's documentation for `anthropic_beta_external_storage` says to do it the other way around. A create also activates the storage, and activation is when Anthropic checks the bucket. The bucket and Anthropic's access to it must therefore be set up before the create runs.

Google Cloud Storage adds a delay: access to a bucket there takes 10 minutes to work after it is granted. Mei-Ling's order is to set up the bucket, grant Anthropic access, wait 10 minutes, and then run the apply that creates the External Storage. The provider is in public beta.